**Tuning `ChatOptions` sampling values for Claude in .NET: worth the effort?**

*A teammate told me to lower the temperature on our chat client. We wrap the Anthropic client with `AsIChatClient()`.*

Not on v13 of the Anthropic C# SDK, the first major version that uses API version `2026-10-21`. The `IChatClient` adapters that `AsIChatClient()` returns now ignore three sampling options: `ChatOptions.Temperature`, `ChatOptions.TopK`, and `ChatOptions.TopP`. Whatever value you assign to them has no effect, so your teammate's advice doesn't apply to this version. If existing code sets any of the three on options passed to such a client, you can remove those assignments so nobody mistakes them for working settings.